When `socat` lives in a directory such as `/opt/admin` that isn't on `PATH`, the network proxy of the Claude Code sandbox needs to be told where it is, because by default Claude Code searches `PATH`. On Linux and WSL2, the only platforms where this applies, an organization does so in managed settings with `sandbox.socatPath`:

```json
{"sandbox": {"enabled": true, "socatPath": "/opt/admin/socat"}}
```

No other settings file can carry the key. Write the path in absolute form, as a relative value is discarded and the `PATH` search takes over.